Aisha has admin rights in one namespace only, and any cluster-wide binding takes her infrastructure group two weeks to approve. She is writing permissions by hand for `cma-dispatcher`, which gives each CMA session its own sandbox pod through Kubernetes Agent Sandbox, and she wonders whether to file that request for token verification.

Her cluster uses the GKE add-on, which needs the direct path (`-claim-mode direct`). On that path the dispatcher needs no SandboxClaim, warm-pool or TokenReview access. It creates the Sandbox directly rather than through a claim, it uses no warm pool, and a pod authenticates with a per-sandbox nonce, accepted only from the address of the sandbox's own Running pod. The ClusterRoleBinding to `system:auth-delegator`, which the claim path (`sandbox_claim`) needs for TokenReview, has no job here.

Preflight matches this on the direct path: the warm-pool check is dropped, and the RBAC check drops TokenReview.